A genealogy app's research agent follows a family line through dozens of steps, so its developer starts pasting a handwritten recap of the agent's reasoning into each new message. A self-hosted Claude Managed Agents server has its own mechanism for this: it can return the model's earlier thinking with each call, so that the model keeps its reasoning.

The switch is `inference.thinking_binding` (`CMA_INFERENCE__THINKING_BINDING`). When it is on, calls include the `thinking.block_binding` field and the `thinking-binding-controls-2026-08-01` beta. It defaults to `true`, except with the `gateway` provider, where it defaults to `false`. Support is limited to the `anthropic` and `bedrock` providers, plus `gateway` with `format: anthropic-messages`.

The developer should confirm both the provider and the setting, since nothing flags the problem. If the setting is off or unavailable, models that omit thinking text by default lose their earlier reasoning, and no error appears.